A Java developer looking for the Claude Platform on AWS client should search for `AwsBackend`, and a Go developer for `anthropicaws.NewClient()`. Rust code uses `aws::Client`, PHP uses `Anthropic\Aws\Client`, and Ruby uses `Anthropic::AWSClient`. In C# the name is `AnthropicAwsClient`, and in TypeScript it is `AnthropicAws`. These seven identifiers are the language-specific names of the SDK client `AnthropicAWS`, which is in beta.